The lobby screen at a software consultancy celebrates employees who earned a badge for a Claude course. One morning it shows a blank course name, and the developer's date formatter crashes on several records.

Both symptoms come from nullable fields in the Claude Academy enrollments that the Admin API returns. The `course_title` field holds the course's title in English, and it is `null` if the course isn't offered to the organization. The `badge_issued_at` field holds the UTC time when the member got the course's badge, and it is `null` if the member doesn't have it.

The screen should therefore show only enrollments whose `badge_issued_at` has a value, which also stops the formatter from receiving `null`. When `course_title` is `null`, it can display a placeholder or the enrollment's `course_id`, such as `acco_tk9do23ky8ac`.